**Q: Categories of breaking change in the Anthropic Terraform provider's review rules? And is the list exhaustive?**

REVIEW.md in anthropics/terraform-provider-anthropic sorts breaking changes into five classes:

1. The configuration is no longer valid.
2. The same configuration plans differently.
3. Existing state no longer reads, or reads as something else.
4. The same plan applies differently.
5. Requirements rise.

The list is not exhaustive. REVIEW.md describes what it gives as examples, not a closed list, and supplies a general test: if an existing user is worse off, it counts. A change that matches none of the listed examples can therefore still be reported as a break.